An open assistant turn can span two Claude API requests when Claude calls a server tool (run by Anthropic) together with a client tool (run by the application). The API attaches the developer's `tool_result` blocks to that turn and runs the deferred tool. For a server tool that Claude called directly, the second response opens with the result block for the earlier `server_tool_use` `id`, followed by new content and a fresh `stop_reason`.